The auto mode classifier, the model that reviews actions for you in Claude Code, receives a defined set of inputs in Claude Code's own classifier requests. These include user messages, your CLAUDE.md content, and tool calls other than some read-only lookups such as file reads. Incoming tool results are covered by another layer: a separate server-side probe scans them and flags suspicious content before Claude reads it.